While Claude works, Hana jots reminders in a separate editor window and keeps losing track of it. She would rather type them into a pane inside Claude Code.

A mod can draw `Input`, a text field that calls `onSubmit` with the typed text when the user presses Enter. In her JavaScript `ui.render` hook, `addNote` is the function she writes to keep each note:

```javascript
const { Input } = $.ui.resolve(e)
return Input({
  key: 'new-note',
  label: 'Note',
  placeholder: 'Type a note and press Enter',
  value: '',
  submitLabel: 'add',
  onSubmit: addNote,
})
```

The terminal shows `Note: Type a note and press Enter`. For longer notes, setting `rows` to 2 or more gives a field that holds several lines. If Hana later wants to choose a category from a list, `Select` draws a dropdown. Both elements work in the terminal, the Desktop app, and VS Code.